**Worked example: checking a memory store on Google Cloud before attaching it**

A developer uses Claude Managed Agents on Google Cloud (Anthropic managed) and has the ID of a memory store, a named container for agent memories. She plans to attach it to a session via `resources[]`. Doing so mounts the store as a directory that the agent can read and write, so she first wants to confirm that the ID points to the store she has in mind.

She calls the Claude API's beta Retrieve a Memory Store endpoint. On this platform the URL holds her project ID and workspace ID, followed by `/invoke` and then the path `/v1/memory_stores/$MEMORY_STORE_ID`. The bearer token is an access token printed by gcloud.

```bash
curl https://claude.googleapis.com/v1/projects/$ANTHROPIC_GOOGLE_CLOUD_PROJECT/locations/global/workspaces/$ANTHROPIC_GOOGLE_CLOUD_WORKSPACE_ID/invoke/v1/memory_stores/$MEMORY_STORE_ID \
    -H 'anthropic-version: 2026-10-21' \
    -H 'anthropic-beta: agent-memory-2026-07-22' \
    -H "Authorization: Bearer $(gcloud auth application-default print-access-token)"
```

The location segment is `global`, and no `anthropic-workspace-id` header is sent in this form, since the workspace is already in the path.

Going by the fields in Anthropic's sample 200 response, she knows what to look at:

- `id`, `name` and `description`, to recognize the store.
- `type`, which is `"memory_store"`.
- `metadata`, an object of string values, such as `{"foo": "string"}`.
- `created_at`, `updated_at` and `archived_at`, timestamps written like `"2019-12-27T18:11:19.117Z"`.

Once the name and description match what she expects, she adds the store to the session's `resources[]`, and the agent sees it as a mounted directory.